**Do `ask` rules with arguments in `builtinToolPolicy` actually prompt on devices that have their own Claude Code managed settings?**

They do, as of Claude Desktop v5.11492.0 (2026-11-12). That release changed `builtinToolPolicy` so that `ask` rules carrying arguments show the approval prompt on devices with their own Claude Code managed settings. Two examples of such rules are `Bash(curl *)` in Code and `Read(~/.ssh/**)`.

There is one exception. If the device's Claude Code managed settings set `allowManagedPermissionRulesOnly`, the change doesn't take effect there. When an argument-style `ask` rule fails to prompt on a device running that version or later, that key is the one to look for in its managed settings.